`outlineLevel` is a paragraph setting that overridden heading styles need in the `docx` JavaScript library so that a table of contents (TOC) works correctly. The docx-js.md tutorial in Anthropic's Resume Generator demo sets it to 0 for H1, 1 for H2, and so on.

```javascript
{ id: "Heading1", name: "Heading 1", basedOn: "Normal", next: "Normal", quickFormat: true,
  run: { size: 32, bold: true, color: "000000", font: "Arial" },
  paragraph: { spacing: { before: 240, after: 240 }, outlineLevel: 0 } }
```